Because sending a DMCA takedown is a sworn statement that carries exposure under 17 U.S.C. §512(f), the provision on knowing material misrepresentations, a drafted notice needs a licensed attorney to review it, edit it and take professional responsibility before submission. A warning saying so, and calling the notice a draft that is not ready to send, closes the chat preview only and stays out of the saved notice file. Claude is told to add it by the send mode of the takedown skill (`/ip-legal:takedown --send`) in the ip-legal plugin of Anthropic's claude-for-legal repository.